The Submission category in the drug/biologics resource table of Anthropic's clinical-trial-protocol skill has two FDA entries. One is the eCTD format, short for electronic Common Technical Document, which the table gives for electronic submission standards. The other is CTD Organization, guidance on how the Common Technical Document is structured. The skill is part of the anthropics/healthcare GitHub repository and consults this table when the intervention being researched is a drug or a biologic.